**`disableDesktopLocalSessions`**

`disableDesktopLocalSessions` ("Disable local Code sessions") is a boolean managed-configuration key for Claude Desktop on 3P (third-party), supported since version 2.42304.0. It turns off sessions of Code, the surface where Claude writes and runs code, that run on the device itself, WSL included. Code then offers only remote environments such as SSH. The key has limits: chats and tasks still run on the device, and Claude Code started from a terminal ignores it.